# Simple or detailed: the two rating scales in the competitive-brief skill

Anthropic's product-management plugin, published in the knowledge-work-plugins repository, includes a `competitive-brief` skill that offers two scales for rating products in a feature comparison. They differ in how many levels they have and in when the skill suggests using them.

The simple scale has four named levels and is the one recommended for most cases.

| Level | Meaning |
|---|---|
| Strong | The capability leads the market, has deep functionality and is well executed. |
| Adequate | The capability functions and gets the job done, but it is not differentiated. |
| Weak | The capability exists but is limited by significant gaps or poor execution. |
| Absent | The product lacks the capability. |

The detailed scale has six numbered levels and is intended for deep-dive comparisons.

| Score | Label | Meaning |
|---|---|---|
| 5 | Best-in-class | It defines the standard others aspire to. |
| 4 | Strong | It is fully-featured and well executed. |
| 3 | Adequate | It meets basic needs without differentiation. |
| 2 | Limited | It exists but has significant gaps. |
| 1 | Minimal | It is barely functional or in early beta. |
| 0 | Absent | It is not available. |

Three labels appear on both scales: Strong, Adequate and Absent. The detailed version adds Best-in-class above Strong, and it has two levels, Limited and Minimal, between Adequate and Absent where the simple version has only Weak.

Two warnings from the skill apply whichever scale is chosen. Feature comparisons get stale fast, so the ratings need regular updates. The ratings also need to be honest about where competitors are ahead; in the skill's words, "A comparison that always shows you winning is not credible."